**Quick one: is cache diagnostics restricted to the newest Claude models? And is there anywhere it just doesn't exist?**

No model restriction applies. Cache diagnostics, which reports where a request diverged from the previous one when you're chasing a prompt cache miss, works with all models on the Messages API, from `claude-opus-5-6` and `claude-sonnet-5-6` back to `claude-haiku-4-5-20251001` and `claude-opus-4-5-20251101`.

Two platforms offer it, both with stable status:

- Claude API
- Claude Models on Google Cloud (Anthropic managed)

The gap is Managed Agents, where cache diagnostics is not available. To use it, call the Messages API and add the `diagnostics` object to your requests.